Forty-five minutes is the longest that Claude Code's `claude ultrareview` subcommand waits by default for an ultrareview, the research preview cloud code review, to finish. A different limit, given in minutes, is set with `--timeout <minutes>`. The output format is adjustable too. Findings are normally printed in formatted form, and a script that wants the raw `bugs.json` payload in their place passes `--json`.